Eighty days ago, a volunteer at a cycling club generated certificates with `openssl` so that Claude could query the route-library server. Now she expects to rebuild everything, including the authority she uploaded to the Claude Console.

Only the server certificate needs replacing. For MCP tunnels for Claude Platform (research preview) on Docker Compose without programmatic access, renewal means signing a new certificate with the existing CA and overwriting `data/tls.crt`. The CA registered in the Console does not change. From `mcp-tunnel/`, setting `TUNNEL_DOMAIN` first if the shell is fresh:

```bash
export TUNNEL_DOMAIN=YOUR_TUNNEL_DOMAIN_HERE
openssl req -new -key data/tls.key -out /tmp/server.csr \
  -subj "/CN=${TUNNEL_DOMAIN}"
openssl x509 -req -in /tmp/server.csr \
  -CA data/ca.crt -CAkey data/ca.key -CAcreateserial \
  -out data/tls.crt -days 90 \
  -extfile data/tls.ext
```

The signing request reuses `data/tls.key`, and `data/tls.ext` is the extension file written during install. The tunnel's proxy picks up the new file automatically.